**Q: Porting thread-helper code from Python to TypeScript. Where do the `await`s go, and do the option names change?**

With `@anthropic-ai/sdk` 1.2.0 or later, you create the message thread helper (beta, Messages API) without `await` and then await each `thread.send`. Request fields such as `max_tokens` and `cache_control` keep their names, while Python's `unsupported_request_behavior` is spelled `unsupportedRequestBehavior`.

```typescript
import Anthropic from "@anthropic-ai/sdk";

const client = new Anthropic();

const thread = client.beta.messages.thread({
  model: "claude-opus-5-6",
  max_tokens: 16000,
  cache_control: { type: "ephemeral" },
  system: "You help plan weekend hikes.",
  unsupportedRequestBehavior: "continue_unthreaded",
});

await thread.send({ role: "user", content: "I want a trail with a lake." });
const reply = await thread.send({ role: "user", content: "What should I pack?" });
```

The first `send` creates the thread and the second continues it. Setting `"continue_unthreaded"` lets the helper send without `thread` if the API refuses threads.